Replies in a language-tutoring app feel sluggish, and its developer guesses each prompt's size by counting characters. Two Claude API features replace the guesswork and the wait. Token counting (`/v1/messages/count_tokens`) counts tokens before a request is sent, and fast mode (`speed: "fast"`) runs the same Messages API endpoint with faster inference.

In the Messages API, both are fully eligible for zero data retention (ZDR), in its Legacy form and the beta Enterprise Frontier Safeguards (EFS) form, and for HIPAA readiness. ZDR applies regardless of the speed setting. The same full eligibility covers citations, data residency (`inference_geo`), effort (`effort`), search results (`search_results` source) and mid-conversation system messages (`role: "system"` messages), which leave nothing stored server-side after the response. For a Covered Model, one that requires 30-day retention by default, Legacy ZDR applies only if the organization qualifies to use that model under it.